A training coordinator keeps onboarding videos for new hires in Tella. She wants to know whether Claude can go beyond editing and help create items, sort them and share them with colleagues.

The tool list of the Tella connector, shown on its Claude marketplace listing, includes names for that work.

Creating and adding:
```
create_video
create_source
add_library_item
```

Playlists and playlist groups:
```
create_playlist
delete_playlist
create_playlist_group
delete_playlist_group
add_video_to_playlist
```

Tags:
```
create_tag
delete_tag
add_video_tag
```

Sharing:
```
add_collaborator_to_video
```

Playlists, playlist groups and tags each have both a create tool and a delete tool. The coordinator can ask Claude in plain language to build an onboarding playlist, add videos to it, tag them and add a colleague as a collaborator on a video.